While writing a request router for a translation service, a developer handles the approved case easily but stalls on the else branch. For one publisher the status field holds an unfamiliar value, for another it is absent, and the developer hoped for a message explaining why.

Both publishers are end customers who apply to Anthropic for zero data retention (ZDR) on Covered Models. The service keeps two Claude API workspaces, one with ZDR and one with 30-day retention. On Claude Platform, the data retention exemption status on a retrieved user profile, at `programs.efs.features.data_retention_exemption.status`, permits a move only when it equals `active`. For any other status, or none, the end customer's requests stay in the workspace with 30-day retention.

The response gives no reason, so a single else branch covers both publishers. Finding the cause starts with asking each publisher where its application stands.